Jamf built a Claude Cowork skill around its performance review spreadsheet. That spreadsheet has seven competency facets and branching logic by level and role. The skill turns it into a guided, interactive experience: it asks the manager the right questions, applies the right rubric for the role, and produces the review. Anthropic describes the example in its Claude Cowork deployment guide.